String formats and the `pattern` keyword are two supported ways to shape a string in a Claude structured outputs schema. The ten formats are `date-time`, `time`, `date`, `duration`, `email`, `hostname`, `uri`, `ipv4`, `ipv6`, and `uuid`. The `pattern` keyword takes a regex and supports a limited set of regex features.

```json
{ "type": "string", "format": "duration" }
```

```json
{ "type": "string", "pattern": "^INV-\\d+$" }
```

Some rules and limits differ on Claude 5.5 and earlier models.